**Why seven roles? We might never keep transcripts in this bucket. And could any of them alter the responses we submit?**

Every Enterprise Frontier Safeguards (EFS) storage stack gets all seven IAM roles whether they are used or not. The benefit is that if you later change what you keep in the bucket, the CloudFormation stack needs no update.

Between them, the roles let Anthropic write, read, maintain, purge and verify retained data; write and delete transcripts; write and delete review cases, summaries and notices; and read cases and your responses. Reading is the limit for responses: no role can write, change or delete them.